# Wait, recover, or escalate: error handling for log verifiers

A verifier for the Access Transparency transparency log (beta, Compliance API) meets several conditions that look like failures. They fall into three classes. In what follows, a checkpoint is the log's signed commitment to all entries so far, and `transparency_log_leaf_index` is an event's position in the log.

## Wait

An event may reach the Activity Feed late. While your organization is enrolled and its log exists, each event enters the log before the feed serves it. A fault that blocks the feed from learning the index causes the feed to hold the event back. The event is in the log all along, and it is served with its index after remediation. For this reason an index-less event dated after log creation and inside an enrolled period is unexpected.

A `404` from the inclusion endpoint for an index you just read off a served event is transient too. Retry after a short delay.

## Recover in code

A partial tile or entry bundle (suffix `.p/{width}`, sent as `Cache-Control: private, no-store`) is superseded as the tree grows, and its address can return `404` once the tile is full. Your client should then request the full tile. Standard tlog-tiles clients handle this.

## Escalate

- **An inclusion proof that never arrives.** The event has an index, a checkpoint covering it should have been published long ago, and the proof remains unavailable.
- **A broken extension.** The log signed a checkpoint for you earlier and can no longer prove that it extends that checkpoint. Record a verification failure. Handlers that group this with usage errors, such as mistyped parameters, hide the result.